Kwame keeps a browser tab pinned to his pull request and refreshes it every few minutes. A test fails, a reviewer asks for a rename, a colleague's merge creates a conflict, and each time he drops what he was doing to push another small fix.

Claude Code's `/ship` and `/steward` commands take over that checking through what they call a watch. A watch is the ongoing work in which Claude keeps checking the pull request from the Claude Code session. During it, Claude works on failing checks, merge conflicts, reviewers' comments, and the findings from its review, and pushes fixes to the branch.

Kwame types `/ship` for a finished change, or `/steward` to skip the review on an open pull request. He should run a watch only where he trusts everyone who can merge to the base branch or push to his branch.